The ticket-triage skill in Anthropic's customer-support plugin begins with a parsing step that tells Claude to extract five things from a ticket. These are the core problem the customer is experiencing, the specific symptoms or errors they see, customer context (account details, plan level, history), urgency signals, and emotional state. Urgency signals cover whether the customer is blocked, whether production is involved and how many users are affected. Emotional state is described as frustrated, confused, matter-of-fact or escalating.